**Sectoral notices in the policy-monitor skill**

The policy-monitor skill belongs to the privacy-legal plugin in Anthropic's claude-for-legal GitHub repository. Its sweep compares saved privacy work with what the privacy policy says, looking for places where practice has moved ahead of the policy. The skill treats the website policy as only one notice. Federally regulated practices require a separate, sector-specific notice, and the website policy does not substitute for it. When the `## Regulatory footprint` section of the plugin's configuration lists a sectoral regime, the sweep therefore compares practice with that regime's notice as well as the website policy, or flags the notice's absence if none has been configured.

Two regimes show the pattern. A financial institution handling NPI (nonpublic personal information) has a GLBA / Reg P footprint. Its comparison document is the GLBA initial and annual privacy notice under 12 C.F.R. Part 1016, or the functional regulator's equivalent. The sweep looks for new NPI categories, sharing with non-affiliated third parties, and changes to opt-out mechanics that the Reg P notice doesn't reflect.

A HIPAA covered entity or business associate is checked against its Notice of Privacy Practices (NPP) under 45 C.F.R. § 164.520. Here the triggers are new uses or disclosures, new routine categories, and changes to patient-rights mechanics. If a business associate agreement (BAA) is signed with a new subcontractor flowing protected health information (PHI) and the NPP is not refreshed to match, the skill counts that as a gap.

A regime in the footprint with no configured notice is reported on every sweep as a standing gap rather than once. The report carries this block:

```
**Sectoral notice coverage:**
- [regime]: [configured notice path + last updated, or "NOT CONFIGURED — flag each sweep until resolved"]
```